**The Review endpoints of the beta Compliance API**

The beta Compliance API on the Claude platform groups its Review endpoints under the path `/v1/compliance/review`. Three resources sit beneath that path: review cases at `/cases`, review notices at `/notices`, and review items at `/items`. Cases and notices each have a list endpoint, and the two lists follow different rules about what they return.

List Review Cases is called with `GET /v1/compliance/review/cases`. Its scope follows the API key, covering the review cases of every organization that the key can reach. Open and closed cases come back together unless the request sets `status`.

List Review Notices is called with `GET /v1/compliance/review/notices`. Notices come from Anthropic and are addressed to organizations, and the list covers the organizations that the API key can reach. One further condition applies. Each notice has a `case_ids` field, and the endpoint returns a notice only when the key can read every case named there. A key that can read some of those cases but not all of them does not receive that notice in the list.

Both lists are sorted newest first by default. The API's type for a sort direction is `BetaComplianceReviewOrder`, which has exactly two values:

```
BetaComplianceReviewOrder = "asc" or "desc"
```

The value `"asc"` means oldest first, and `"desc"` means newest first, the same ordering that the case list and the notice list use by default.